`MODEL` sets the main agent's model in a breakout's `config.py` in Anthropic's Python Agent SDK workshop (`anthropics/agent-sdk-workshop`). Its default is `"claude-sonnet-4-6"`. The workshop suggests two alternatives: `"claude-opus-4-6"` for quality and `"claude-haiku-4-5"` for speed. The setting concerns the main agent, while the pre-built sub-agents have their own model, haiku.

```python
MODEL = "claude-sonnet-4-6"
```